Developers who call Claude on Amazon Bedrock and want to read what AWS wrote when it presented Claude Sonnet 4.5 on the service can turn to the AWS blog. The link is https://aws.amazon.com/blogs/aws/introducing-claude-sonnet-4-5-in-amazon-bedrock-anthropics-most-intelligent-model-best-for-coding-and-complex-agents/. It opens a post that counts among the additional resources for Claude on Bedrock's `bedrock-runtime` endpoint, and the post carries the title "Introducing Claude Sonnet 4.5 in Amazon Bedrock".